**What a Claude Code plugin is and how it is laid out**

Claude Code is Anthropic's agentic coding tool, and a plugin is an extension to it. A plugin can add custom slash commands, specialized agents, hooks and MCP servers. Plugins can be shared across projects and teams, which gives everyone who uses them consistent tooling and workflows.

The plugins README in the anthropics/claude-code GitHub repository describes a standard structure that each plugin follows. A plugin is a folder, and two files in it describe the plugin itself. The metadata file is `plugin.json`, which sits inside a `.claude-plugin/` subfolder, so its path is `.claude-plugin/plugin.json`. The documentation is a `README.md` placed at the root of the plugin folder.

The remaining parts are marked optional, and all of them sit at the plugin root:

- `commands/` holds slash commands.
- `agents/` holds specialized agents.
- `skills/` holds Agent Skills.
- `hooks/` holds event handlers.
- `.mcp.json` is a file for external tool configuration.

Since these five parts are optional, two plugins can follow the same standard and still contain different things. One might have a `commands/` folder and nothing else from the list, while another might have `agents/`, `hooks/` and `.mcp.json`.

There are two ways to bring a plugin into a project. The `/plugin` command in Claude Code installs plugins from marketplaces. The alternative is to configure plugins in the project's `.claude/settings.json` file. The two dotted folder names are easy to confuse: `.claude-plugin/` belongs to a plugin and holds its metadata, while `.claude/` belongs to a project and holds the settings file.